**Recovering from a 503 after simultaneous Plugin writes**

Pausing for a second or two and resending is the right response when a Claude Enterprise organization's installation-setting write is answered with `503` because other writes for the same Plugin arrived at the same moment. Repeating the write is safe. The Plugins API's Set Plugin Installation Setting endpoint (`POST /v1/organizations/plugins/{plugin_id}/installation_settings/{target}`) marks this particular `503` with `x-should-retry: true`. Sending each Plugin's writes one at a time is the advised way to call it.